A customer emailed Ingrid's bicycle repair shop to say that the AI agent on the phone had quoted the wrong pickup day. Ingrid wants to see what was actually said, hear the call herself, and pull the week's calls into one place.

Her agent runs on ThunderPhone, a voice AI platform for phone agents, and the ThunderPhone connector lets Claude review calls from her workspace. The review covers a call's status, transcript, grade and recording link, along with exports. The tools are `get_call`, `get_call_transcript`, `get_call_grade`, `get_call_audio_url` and `export_calls`. Ingrid can ask Claude for the transcript of the disputed call to read the wording, request the recording link to listen to it, check the grade that the call received, and then ask for an export of calls.